# Runbook review: unpausing an agent on Kubernetes (Python SDK)

A team that runs self-hosted Claude Managed Agents on Kubernetes submitted a runbook for unpausing an agent. The goal is to keep each session's `/workspace` volume, where its files are stored. The review raised three points.

**Draft: "Any pause resets the retention days."**
That holds only under a condition. The days of `dispatcher.retentionDays` go back to zero only when the dispatcher has recorded the pause. Its check runs every 5 minutes, and nothing is recorded unless the setting is above `0`.

**Draft: "Files can't be deleted while the agent is paused."**
The team's cluster is behind the latest release. In that situation, check whether `dispatcher.retentionDays` can delete files during a pause, and reword the line to match the result.

**Draft: this script, run right after the pause request.**

```python
client = Anthropic()

for session in client.beta.sessions.list(
    agent_id="agent_local_011CYm1BLqPXpQRk5khsSXrs", statuses=["idle"]
):
    print(session.id, client.beta.sessions.update(session.id).updated_at)
```

The code is right. Calling `client.beta.sessions.update` with just the ID is an update with no changes, which resets the session's idle time, and the printed `updated_at` comes from the response. The timing is wrong. Immediately after a pause request the agent's status can still be `pausing`. Wait for `paused`, and move the script to just before the unpause request. Add a line that an administrator must be the one to run it.